The fullscreen startup dialog in Claude Code, once accepted, relaunches the session into fullscreen rendering, a research preview. If that relaunched session crashes, the usual notices are skipped. Claude Code prints neither `Claude Code's fullscreen renderer didn't finish starting last time on this machine` nor `Claude Code's fullscreen renderer has repeatedly failed to start on this machine`, and it doesn't show the dialog again on that Claude Code version.